Creating an issue and adding a link to an issue are the two issue operations that Claude has tools for when it works with a Dagster+ deployment through a marketplace plugin. The tools are named `create_issue` and `add_link_to_issue`. Both appear in the tool list of Dagster+ MCP, which the Claude marketplace presents as a way to investigate issues and take action in Dagster+.